# Troubleshooting: a role grant that nobody remembers making

**Symptom.** The Claude Compliance API feed (`GET /v1/compliance/activities`) shows a `role_assignment_granted` activity on a project, yet no one shared that project by hand.

**First check.** Read the activity's `basis` field. It is an optional, nullable string that states why a role was granted automatically instead of through someone sharing the resource. The fields `resource_type` (for example "chat_project") and `resource_id` tell you which resource the role is on.

**If `basis` starts with "meeting_".** The project is one that holds a meeting's Claude Meetings notes, and the value describes the grantee's part:

- "meeting_invitee" is a person who was invited to the meeting.
- "meeting_owner" is the member the project was created for.
- "meeting_sender" is the member whose request or Auto-join setting caused the project to be created for someone else.

**If `basis` is "desktop_project_move".** The grantee owns a local project that Claude Desktop moved to their Claude account, where it became a private project.

**If `basis` is missing.** Several explanations fit, so compare them with `created_at`:

1. The grant was a direct share, which has no `basis`.
2. The grantee is the owner of any other new project, which also has none.
3. The grant was automatic but was recorded before the field existed (September 2026).
4. The grant came from a Claude Desktop project move recorded before "desktop_project_move" existed (November 2026).

An empty `basis` therefore does not establish that a person shared the resource, particularly on older activities. The four values above are examples, so code that reads the field should tolerate others. The matching `role_assignment_revoked` activity has no `basis` field.